**Sending `null` won't switch off Managed Agents delegation**

A developer who wants to stop an agent from delegating or from starting workflow runs might try clearing the setting with `null`. In the Claude Managed Agents beta, that turns the capability on, because `null` restores the default, and both `subagents` and `workflows` default to enabled under `multiagent_20261001` (a type missing from Amazon Bedrock). The value that switches either one off is `{"type": "disabled"}`, and it persists until a later update re-enables the setting.

```json
{
  "multiagent": {
    "type": "multiagent_20261001",
    "subagents": { "type": "disabled" }
  }
}
```